Mireille writes wedding speeches with her clients. One groom worries that a toast polished with AI help will feel fake, although every story in it is his and he chose each line. Mireille senses that he is mixing two worries together.

The Creative Value Lens lesson in Claude Academy's AI Fluency for Creative Work course separates them. It describes authenticity as having two parts: the decisions in the work itself, and what the audience perceives. Mireille can walk the groom through both, first listing the choices he made in the toast and then considering how the guests will receive it. The lens names three kinds of value, Creative Expression, Human Connection, and Distinctiveness, and authenticity ties most directly to Human Connection, the relationship the work facilitates. For this toast, that is the dimension Mireille and the groom should examine most closely.